Asking to "wrap an API for Claude" or to "expose tools to Claude" does not mention the Model Context Protocol (MCP) by name, yet both requests are meant to start the same skill as "build an MCP server", "create an MCP", "make an MCP integration" and "make an MCP app". A broader discussion about building something with the protocol is intended to start it too. The skill in question is `build-mcp-server`, the entry point of the mcp-server-dev plugin in Anthropic's claude-plugins-official repository.